An algebraist's automated run proved a theorem, tried for a stronger version, and found a counterexample to the stronger version. He expects the run to report failure, or to spend more worker runs checking the counterexample.

The math-proof plugin's siege skill (`/math-proof:siege`) calls for neither. The stronger version was a raised goal, one the judge sub-agent adopted after proving an earlier goal. A refuted raised goal is not the run's verdict, and its refutation needs no verify queries, because the rule requiring those checks applies to a goal the run may conclude on.

The judge records the refutation in the claims ledger, naming the refuting file, and re-states the previously proved goal below it, citing its earlier entry:

```
REFUTED: [GOAL] …
PROVED: [GOAL] …
```

Lines are numbered in file order, so the proved goal is now the newest `[GOAL]` line, and the judge concludes on it.